The owner of a contract machining business wants her estimators to see exactly how a price was built, yet she does not want customers reading her hourly figures. The quote-build skill in the Claude for Manufacturing plugin separates the two audiences by having Claude assemble two documents.

One is the customer-facing quote, which uses the plant's own template. It contains no hours, ranges, rates, paths or basis labels. The other is the internal cost-basis sheet, and labor, burden and margin rates are shown there, never on the customer's copy. One limit reaches further: rates held in the variables `MFG_LABOR_RATE`, `MFG_BURDEN_RATE` and `MFG_MARGIN_RULES` are checked by name and never printed. The split lets the skill keep its rule that the cost basis is always shown while the customer's document stays free of those details.